A pottery studio's developer moved the class-booking agent to a newer Claude model and wants a checklist of places where the old one could still be running before she calls the job done.

An agent update in Claude Managed Agents (beta) produces a new agent version, and several things don't follow it automatically:

- **Version pins.** Code that creates sessions from a fixed version keeps that version until the pin is changed.
- **Scheduled deployments.** The studio's weekly kiln-schedule job stays on the old version until the deployment is moved.
- **Agents that list this agent.** Each must be updated so that its list references the new version.
- **Session overrides.** Code that overrides the model when creating a session needs the new model and its settings written there too.

Any agent that she updates along the way gets a new version as well, so the checklist repeats for it.